Registering a bucket and attaching one have different effects for a platform offering Enterprise Frontier Safeguards (EFS) on Claude Platform, Claude Platform on AWS, or Claude Models on Google Cloud (Anthropic managed). Registration by itself starts no access record. Attaching a bucket or a customer-managed key, which Anthropic can refuse while Anthropic Human Review is on, does. So does enabling EFS or switching Human Review off, whether the workspace is new or existing. The feature these actions enable is Access Transparency, the Compliance API record of data access by Anthropic personnel.